**I'm new to this. How do I tell the Claude Admin API to delete a project tag instead of setting it?**

Send `null` as the value. In Update Project Tags (beta, for eligible Claude Enterprise organizations), the `tags` body parameter is a map of changes. A string of 1 to 256 characters sets or replaces a tag key's value, and `null` removes it:

```json
{"tags": {"team": "design", "region": null}}
```

This sets `team` and removes `region`, assuming both are tag keys in your organization. Keys that you don't name keep their values, and sending `{}` as `tags` changes nothing, so an empty map won't clear the project. One request can name at most 64 tag keys.